**A custom CA path is displayed, but did Claude Code load the file?**

Seeing your custom Certificate Authority file's path in a Claude Code session doesn't prove that the certificates were read. The place to verify loading is the debug log: launch with `claude --debug`, open `~/.claude/debug/<session-id>.txt`, and find either the `CA certs: Appended extra certificates` entry or a `Failed to read` or `Failed to load` entry. The display that can mislead here is the **Additional CA cert(s)** row of `/status`, which repeats the `NODE_EXTRA_CA_CERTS` path and doesn't test the file.